**More than the executive version**

A business unit director running a takeover finds the board's short update too thin. She needs to see which review areas are stuck and what happens next.

In Anthropic's anthropics/claude-for-legal repository, the corporate-legal plugin's deal-team-summary skill has a deal lead tier that keeps the exec-tier content and adds four sections. "All open issues by category" lists red and yellow findings as one-liners linking to the full finding. "Progress" is a table:

```markdown
| Category | Docs reviewed | Coverage | Reds | Yellows | Status |
|---|---|---|---|---|---|
| [name] | [N/M] | [%] | [N] | [N] | [Complete / In progress / Blocked] |
```

"Gaps and follow-ups" records outstanding supplemental request items and questions to management. "Next 72 hours" says what is being reviewed and which briefings are scheduled. The working team tier uses the same structure, but every finding gets its full house-format block instead of a one-liner.